`CLAUDE_CODE_SESSIONEND_HOOKS_TIMEOUT_MS` behaved more narrowly before Claude Code v2.1.268. In those versions the environment variable raised only the overall time budget for `SessionEnd` hooks, the hooks that run when a session ends. A hook without its own `timeout` setting was still canceled after 1.5 seconds. From v2.1.268 on, the variable's value in milliseconds also serves as the timeout for such hooks.